How far a task reaches decides which of two Claude Platform tools to pick. If it needs an entire desktop, the computer use tool is the match, and Claude handles it using only screenshots and coordinates. If it stays on webpages and consists of acting on them, or if the pages assemble their content with JavaScript, the better fit is a tool that drives a browser run by your application: the browser use tool.